**Q: I just joined our security team and I'm getting up to speed on Claude. What kinds of security products can receive data through the Claude Compliance API?**

According to Anthropic's Claude changelog, the over 100 security and compliance tools that integrate with the Claude Compliance API cover eight areas:

- data loss prevention (DLP)
- SASE
- data security
- SIEM and security operations
- identity
- eDiscovery
- AI security posture management
- AI observability and telemetry

The last two categories are specific to AI: posture management on one side, observability and telemetry on the other. These integrations are for IT and security teams on Claude Enterprise and the Claude Platform who want to send Claude data to tools that they already use.